**Windows Bash fixes for Team, Enterprise and API key users**

Windows users of Claude Code on Team, Enterprise or API keys received version 2.1.335's Bash fixes with the release of 2.1.336 on December 3, 2026. The fixes concerned long commands, path hints and the working folder. Anyone on Windows who does not want the command split can turn it off with `disableWindowsBashCommandSplit`.